An intensive care physician is planning a trial in which some patients may be too ill to agree for themselves, and others will not speak English. He needs a place in the protocol to explain how their permission will be obtained.

Section 10.1.1.2, Consent Procedures and Documentation, of the NIH/FDA clinical protocol template in the clinical-trial-protocol skill (Anthropic's anthropics/healthcare GitHub repository) is that place. It asks how informed consent will be administered and calls for descriptions of any proposed waivers or alterations to informed consent, any special circumstances in obtaining it, plans for consent from speakers of languages other than English, and procedures for surrogate consent for those unable to consent on their own behalf. He writes out the surrogate consent procedure for incapacitated patients and the plan for non-English speakers, and describes any waiver or alteration he proposes.